# Version checklist for git behavior on Claude Code self-hosted runners

Several git behaviors of a self-hosted runner, the process that executes Claude Code cloud sessions inside your network, depend on the versions installed in the runner image. Self-hosted environments are in public beta on Team and Enterprise plans. Go through these questions when building or upgrading an image.

**Is git 2.34 or later?** The `--configure-git` flag, which has the runner write global git config at startup, enables SSH-format signing of commits and tags. Each commit passes through a runner-managed shim that signs via Anthropic's signing service with the session's own credentials, and GitHub can verify the result against Anthropic's published SSH signing key. On an older git, the runner's startup check fails and it exits with an error.

**Is Claude Code v2.1.229 or later?** On earlier versions, repository preparation could hang while Git Credential Manager waited at a prompt. The runner now sets `GCM_INTERACTIVE=never` for its built-in clone and fetch.

**Is Claude Code v2.1.257 or later?** From this version, `--configure-git` includes `push.negotiate = true` in the config it writes. With that setting, git finds out from the git host which commits are already there before it packs a push.

**Is the runner on v2.1.280 or later?** This matters if your `checkout` or `post-session` lifecycle hooks create commits. On such a runner started with `--configure-git`, those commits are signed as the session as well. They differ from commits made in the session in one respect: the `Co-authored-by:` trailer for the session's creator isn't added.